**Q: I need to find everyone who has a given skill in Zoom Contact Center. I believe that API is filed under the user read scope rather than the skill scope. Can you confirm?**

Confirmed. List users of a skill is associated with Zoom's classic OAuth scope `contact_center_user:read:admin`, which views all contact center users' details. The Zoom plugin for Claude's `classic-scopes.md` reference lists seven APIs for that scope:

- Get a user's profile
- List users' profiles
- List user's devices
- List user's queues
- List user templates
- List users of a skill
- Get an inbox's users

The reverse lookup, List user's skills, belongs to `contact_center_skill:read:admin`.